**Design note: choosing a platform for a Managed Agents integration**

*Context.* The team plans to define a code-triage agent with Claude Managed Agents. An agent here is a reusable, versioned configuration holding a model, system prompt, tools, MCP servers and skills, and each session refers to it by ID. The planned model is `claude-opus-5-6`. The open question is where to run it.

*Options.* Agent configurations are offered on the Claude API, on Claude Platform on AWS, on Amazon Bedrock and on Claude Models on Google Cloud (Anthropic managed). All four have the Managed Agents API in beta, and all four list it with all models. Neither release status nor model coverage for this feature separates the candidates. Amazon Bedrock needs a closer look before selection, because parts of agent definition work differently there.

*Data handling, recorded for reference.* The terms below describe Managed Agents and apply to its `/v1/agents`, `/v1/sessions` and `/v1/environments` endpoints, so they reach agent definitions and environments as well as sessions.

- Zero data retention (ZDR): Managed Agents is ineligible. The only case carved out is self-hosted Managed Agents under Legacy ZDR.
- HIPAA: Managed Agents is ineligible, and no sub-feature is exempt from that.

The triage project has no ZDR or HIPAA requirement, so these terms do not block it. They are noted so that anyone reusing this design knows what the three endpoints are eligible for.

*Decision.* The team will build on the Claude API, where its other services already run, and label the integration as depending on a beta feature.